Whitespace tolerance in the Claude API's preserved-thinking prefix check covers two cases. Leading or trailing whitespace of a text block is disregarded, and so is a text block made up of nothing but whitespace. The check verifies that the conversation before a replayed thinking block has not changed, and neither difference counts as a change. A text block stored as "Done.\n" and sent back as "Done." therefore leaves later thinking blocks valid.